**Q: What shapes can `fallbacks` take in a Claude API request, and do they need the same beta flag?**

There are two shapes, and their beta requirements differ. `fallbacks` tells the Claude API to re-run a refused request on another model in the same call.

- **Array:** a list that names the fallback models. It works with `server-side-fallback-2026-06-01` or `server-side-fallback-2026-07-01`.
- **Scalar:** the string `"default"`. It requires `server-side-fallback-2026-07-01`.

The array form in the Python SDK:

```python
response = client.beta.messages.create(
    model="claude-fable-5-2",
    max_tokens=16000,
    betas=["server-side-fallback-2026-07-01"],
    fallbacks=[{"model": "claude-opus-4-8"}],
    messages=[{"role": "user", "content": "Review this migration plan"}],
)
```

The July value covers both shapes. Neither shape is accepted by the Batches API, and the parameter is unavailable on Amazon Bedrock, Vertex AI and Microsoft Foundry.